**A failed scan result that currently blocks nothing**

A plugin version can carry a bad scan result and still be usable, which is normal while scanning is switched off. The result has not been discarded: it begins to count at the moment someone switches scanning on. Code that calls Claude Platform's Plugins API cannot look the setting up, because none of the API's fields reveal it. The safe default is therefore to assume that content scanning is on, and to set that assumption aside only when you know that it is off.